Prompt v1 is the first version of the prompt tested in the prompt evaluation lesson of the Claude Academy course "Claude with Google Cloud's Vertex AI". It is a short Python f-string that asks Claude to solve a task:

```python
prompt = f"""
Please provide a solution to the following task:
{task}
"""
```

The `{task}` placeholder is filled in from each entry of the evaluation dataset, the set of test inputs, so one template covers every AWS coding task being tested.